Benchmarking Claude Fable 5.2 against Claude Sonnet 5.6 on the Claude API with out-of-the-box settings compares one model at `high` with another at `medium`. The same mismatch appears when either Fable model, Claude Fable 5 or Claude Fable 5.2, is set against Claude Opus 5.6 or Claude Haiku 5.5, which also start at `medium`. These values are the defaults of the effort parameter, and models listed without such a value lack support for effort.